`InputRequiredResult` is a result type in the Model Context Protocol (MCP) 2026-07-28 schema. A server returns it to tell the client that the request cannot be completed until additional input is supplied. Its `inputRequests` field (a map of server-initiated requests for the client to fulfill) and its `requestState` field (a string) are each optional individually, but at least one of the two MUST be present.